The default access policy of the Claude Code iMessage plugin is `allowlist`, because the plugin reads the user's personal Messages database, `chat.db`. Under this policy, texts from other people are dropped silently, with no auto-reply, until their handle has been added. A handle is a phone number or an Apple ID email address. Using an example number, the command to add one is:

```
/imessage:access allow +15551234567
```